Someone who wants to find out which ARAG insurance policies in Spain might suit them, and to have the protection described in everyday terms inside a conversation with Claude, can add a connector built for that purpose. The operator and publisher is InfiniteWatch, acting with authorisation from ARAG. In the Claude marketplace the connector appears under the name ARAG Spain Insurance Products.